A `get_employee` tool that takes a single ID forces an agent on the Claude API through a long string of calls when a task covers a whole department. Redesigning that custom tool to take a list of IDs, or enlarging the page size of a listing tool, cuts the number of calls that the task needs. The price is more input tokens and a faster-growing context, which should be weighed before adopting the change. The design principle is to return more per call.